Files sent by URL get specific treatment from the prefix check, the Claude API test that decides whether earlier thinking is still valid on models with preserved thinking. The API compares the bytes it fetched from the URL and does not compare the URL string. A signed URL that has expired can therefore be swapped for a newly signed one, provided that it points to the same file, and the thinking that follows it in the conversation remains valid.